The `claim-chart` skill of the litigation-legal plugin in Anthropic's claude-for-legal repository treats contract claims over goods separately in its civil element charts. When the dispute involves goods and the jurisdiction follows Article 2 of the U.C.C. (Uniform Commercial Code), which the skill describes as all 50 states except Louisiana, Claude is told to load the U.C.C. breach elements. Those cover conforming tender, acceptance / rejection / revocation, cure, cover and seller's remedies. Claude presents them next to the common-law breach elements and lets the user choose between the two.